**How many Claude Code team memory entries did an update touch?**

The size of a change to Claude Code team memory is reported as numbers. Entries created or updated are counted in `keys_written_count`, and entries removed are counted in `keys_deleted_count`; both are optional and may be null. Code that reads the `claude_code_team_memory_updated` activity from the Claude Compliance API should rely on these counts, since the arrays `keys_written` and `keys_deleted` have been withdrawn and never carry data. The same is true of the `repo` field.